**Q: How do I recover from `s3_mount_error` in a Managed Agents session on Amazon Bedrock, and when do I give up on the session?**

In the beta Claude Managed Agents API on Amazon Bedrock, this error's `retry_status` is always `exhausted`. Fix the cause if there is one, then send a new message, which makes the session attempt its mounts and copies again. Leave out messages the session already accepted, since they are kept.

Create a new session when the sandbox stopped while a tool call was running and your retry also fails. Note that the error can end a running turn with the stop reason `retries_exhausted`, while an already idle session keeps its stop reason and emits no further `session.status_idle` event.